# East and West: the same target release, two different task lists

A company runs self-hosted Claude Managed Agents on two Kubernetes clusters. East is on 0.17.0 and West is on 0.16.0. Both preload images on their nodes, and both are headed to 0.20.0.

The required changes are grouped by starting release. An operator works through the groups, stops after the one for the installed release, and then goes on to stop running work. East therefore covers the 0.18.0 and 0.17.0 groups. West covers those two plus the 0.16.0 group.

| Task | East (0.17.0) | West (0.16.0) |
| --- | --- | --- |
| Set `dispatcher.retentionDays` to `0` | Yes | Yes |
| Rename custom tools that start with `ant__` | Yes | Yes |
| Copy files from leftover `/workspace` volumes | No | Yes |
| Set `image.pullPolicy` to `IfNotPresent` | No | Yes |

**Shared tasks.** On Kubernetes, 0.17.0 and earlier can delete files that a session still needs when `dispatcher.retentionDays` exceeds `0`. Both teams apply `0` to the old release ahead of the upgrade, and because they deploy with Argo CD, they do it there. East has paused an agent, so it holds the value at `0` until that agent's sessions have run again. An agent with an `ant__` tool can't start sessions after 0.17.0. Each team renames the tool in a new agent version, points coordinators and clients to it, and keeps clients handling both names until existing sessions end.

**West only.** Its upgrade can permanently delete the `/workspace` volumes of sessions that were deleted or lost in a restore, so the team copies what it needs while 0.16.0 is still up. It also puts `IfNotPresent` in every sandbox values file, because its sandboxes won't start on the preloaded images otherwise.